A child enrolled in a trial may reach adulthood or become emancipated while the study is under way, so the protocol should set out a re-consent process. What it says about consent for children and other vulnerable participants should also agree with Section 5.5, Strategies for Recruitment and Retention. Both instructions are given for Section 10.1.1.2 of FDA-Clinical-Protocol-Template.md, an asset of the clinical-trial-protocol skill in Anthropic's anthropics/healthcare repository.